**Is there any way to know if someone at Anthropic has looked at the data we send through Claude?**

There is, for eligible organizations, through a feature called Access Transparency. Anthropic announced in its changelog on claude.com that Access Transparency is now available and that eligible organizations can request it. Once an organization has it, an event is recorded when Anthropic personnel read that organization's retained content. The content covered is retained Claude Messages API content and retained Claude Code content. An organization gets Access Transparency by asking for it, and the announcement limits the offer to organizations that are eligible.